**Q: I enabled `CLAUDE_CODE_RETRY_WATCHDOG` in our pipeline. Surely Claude Code gives up on an overloaded API after some built-in time limit?**

It doesn't. With the watchdog on and no limit configured, the wait on `429` and `529` capacity errors is unlimited. To bound it, set `CLAUDE_CODE_RETRY_WATCHDOG_MAX_WAIT_MS`, the maximum time in milliseconds that each API request spends waiting out those errors. This example allows ten minutes:

```bash
export CLAUDE_CODE_RETRY_WATCHDOG=1
export CLAUDE_CODE_RETRY_WATCHDOG_MAX_WAIT_MS=600000
```

The limit is per API request, so it isn't a time limit on the whole job. It applies when `CLAUDE_CODE_RETRY_WATCHDOG` is set, and it requires Claude Code v2.1.295 or later.